Treasury forecasts, intercompany positions and PSP reconciliations can be queried from Claude in ordinary words, and so can cash, debt, accounting and payments. That is the claim made in the Claude marketplace listing for the Embat plugin, which adds that the answers draw on the user's real numbers in Embat.